Tier 2, the fixable class of preserved-thinking breaks on the Claude API, groups four causes: a tool set changed mid-conversation, a same-name tool whose description or schema is rebuilt, a per-turn reminder that is injected and then stripped, and tail state re-rendered every turn. Each alters content sent before a `thinking` block, which invalidates that block on models such as Claude Fable 5.1. The remedy is append-only, meaning that nothing already sent is changed. Tail state, for example, is appended as new turns rather than rewritten.